**When Anthropic staff can look at retained Claude Science data**

A security incident, a legal obligation, or a flag from automated safety systems is the kind of specific reason Anthropic personnel need before viewing retained content from the Claude Science desktop app. Only staff whose role calls for it get access, and that access is controlled and logged. This human review process applies to model-call logs of requests to Claude, skills members publish, and Compliance API transcripts, and what it examines doesn't go into training Claude models. Member-sent feedback follows separate handling. Access to the standalone app ended December 16, 2026, or January 8, 2027 on Enterprise.